**`type` versus `name` in a toolset `configs` entry**

`type` carries the same value as `name` in a `configs` entry of the Claude Managed Agents toolset (beta). You may leave it out when you construct an entry, since the server infers it from `name`. Responses always include it. The union typing that the SDKs apply to these entries has no effect on the JSON they serialize to. When entries set only `name`, `enabled` and `permission_policy`, the request is valid either way, so both of these work:

```json
{ "name": "web_search", "enabled": false }
```

```json
{ "type": "web_search", "name": "web_search", "enabled": false }
```